At a veterinary clinic chain, one Ruby job posts a request to an agent and a second process starts listening for progress a few seconds later. Whatever the agent did in that gap never reaches the listener, and adding retries around the listener changes nothing.

The cause is how event streams work in Claude Managed Agents: a session's stream delivers only events that occur after it opens. The fix is the stream-first pattern, in which the stream is opened before the user message is sent. In the Ruby SDK (the calls live under `client.beta`), that order looks like this:

```ruby
stream = client.beta.sessions.events.stream_events(session.id)

client.beta.sessions.events.send_(
  session.id,
  events: [{
    type: "user.message",
    content: [{type: "text", text: "Tidy today's appointment notes"}]
  }]
)
```

Only after both calls does the code iterate with `stream.each`. The trailing underscore in `send_` avoids shadowing Ruby's `Kernel#send`.